Four configurations made up Anthropic's consult check of Claude Sonnet 5.5 with a Claude Opus 5.5 advisor, a second model reached through the advisor tool. Two effort levels were each tried with and without the system prompt that the advisor tool documentation suggests for coding tasks. Problems on which Sonnet 5.5 consulted, out of 20 from SWE-bench Pro:

| Effort | Without prompt | With prompt |
| --- | --- | --- |
| `high` (default) | 0 | 0 |
| `xhigh` | 3 | 4 |

The check ran on September 24, 2026, with one attempt per problem.